**Q: We picked a formal queue when we set up the legal-clinic plugin. My understanding is that it stays in force even after I write review gates into a practice-area guide. Is that so?**

That's right. The supervision model for the legal-clinic plugin in Anthropic's claude-for-legal repository is chosen at cold-start setup, from three options: formal queue, configurable flags or lighter-touch. A guide written by `/legal-clinic:build-guide` does not override that choice. Its review gates, which say what work product routes to the supervising attorney, refine the model for one practice area and don't replace it. Your formal queue remains the clinic's supervision model, with the guide adjusting the details for the practice area it covers.